The Claude Managed Agents reference covers three groups of Claude API endpoints: Agents, Sessions, and Environments, all in beta. They define agent configurations, run stateful sessions in managed cloud sandboxes, and configure sandbox templates, respectively. The Messages API reference has a different scope: it is the complete API specification for direct model interactions, which use `POST /v1/messages`.